A platform engineer named Tomás runs four remote tool servers for his logistics company and wants to retire the one that people have stopped using with Claude. His report lumps every server into one row labeled "mcp", so he cannot tell them apart.

That label comes from `integration_type` in Anthropic's Compliance API activity feed (`GET /v1/compliance/activities`), and it names only the kind of integration. When the integration is a remote MCP (Model Context Protocol) server, the `integration_user_connected` and `integration_user_disconnected` activities identify the specific server with two further fields. `mcp_server_id` is the server's ID, and `mcp_server_name` is its display name.

Tomás can group the connections and disconnections by `mcp_server_id` and print `mcp_server_name` as the readable label. Both fields are optional and nullable, so his code should handle records in which either one is missing or null.